Tomás, a software architect at an online retailer, was sketching an automated outage responder and got stuck on one choice. Some ready-made abilities would be useful, but certain actions had to run through code his company wrote. He assumed he would have to pick one approach.

Both can be used together. In Anthropic's webinar "Cooking with Claude: Building an SRE Incident Response Agent", the site reliability engineering (SRE) agent is built with Claude Managed Agents and mixes two kinds of tools. One kind is the built-in toolset that comes with Claude Managed Agents. The other is custom tools, which the developer's own application handles. The webinar's example of the second kind is custom tools that let the agent open a pull request, a proposed code change, and that hold the action for a human's final call.